A gardening advice bot has a pest-identification helper agent whose web lookups all fail, although the search tool is plainly still offered to it. The main agent permits only `example.com`, and the helper permits only `example.org`.

The cause is an empty overlap. In a multiagent session on Claude Managed Agents (beta, header `managed-agents-2026-04-01`), `web_search` and `web_fetch` reach a host only if every applicable `allowed_domains` list covers it. When the combined lists share no domain, the tool is not removed: it stays available to that agent, but each call fails. The failure is a `url_not_allowed` error whose text includes `no domain is permitted`, and the tool description tells the model the same thing.

Because `url_not_allowed` is also the code for an ordinary disallowed `web_fetch` URL, the developer should check the text for `no domain is permitted` to recognize this case, then compare the two agents' lists.